Two agents take part in an Outcome, the grade-and-revise loop of the Claude Managed Agents beta, and each receives its own instructions. Text that says what to produce, such as "write a brief covering these seven topics", is meant for the writer agent and belongs in `description`. Text that says how to verify the result, such as the bar each topic must meet, is meant for the grader and belongs in `rubric`. Both fields are sent in the same `user.define_outcome` event.